**Q: We publish our Zoom SDK app on the Play Store. Is it true Google Play can hand each user only the CPU architecture their phone needs?**

It is true, provided you distribute the app as an Android App Bundle (AAB). The SDK Size Optimization guide in the Zoom plugin of Anthropic's knowledge-work-plugins repository lists this among the Zoom-recommended Android methods and shows this Gradle setting:

```gradle
android {
    bundle {
        abi {
            enableSplit = true
        }
    }
}
```

With an app bundle, Google Play automatically generates device-specific APKs. Each user downloads only the architecture matching their device, which reduces the download size. The guide describes the saving as automatic and per-device rather than giving a fixed figure.